A migration checklist from Amazon Bedrock to Claude Platform on AWS should ask where the region comes from. With `AnthropicBedrock`, an application may have been running in `us-east-1` without ever saying so, because that client falls back to it. Clients for Claude Platform on AWS, which Anthropic operates, assume no region and throw at construction when none is given. Pass it to the constructor, as this PHP example does, or set `AWS_REGION` in the environment:

```php
$client = new Anthropic\Aws\Client(awsRegion: '...', workspaceId: '...');
```